Where does Claude Code remember which plugin marketplaces a user has added? The list lives in a single registry file under the user's home directory. A command such as `claude plugin install` that relies on the registry stops with an error whenever that file is unusable, for instance when it holds invalid JSON or entries that don't fit the registry schema. The file to inspect is `known_marketplaces.json`, at this path:

```text
~/.claude/plugins/known_marketplaces.json
```